Remove User, part of the beta organization Users API on the Claude platform, removes a member from the organization. It uses the `DELETE` method on the member's path, where `user_id` identifies who is removed. It differs from Sign Out User, which ends a member's sign-ins without removing them from the organization.

```
DELETE /v1/organizations/users/{user_id}
```